While building a thin HTTP wrapper for an internal admin tool at a publishing house, Henrik has to decide which headers his "retire this stored login" function should accept as arguments. He would like to model them with the right types and mark correctly which ones can be omitted.

The call he is wrapping is Archive a Credential, a beta endpoint of the Claude API at `POST /v1/vaults/{vault_id}/credentials/{credential_id}/archive`. It lists three headers, and all three are optional:

- `anthropic-version`, a string
- `anthropic-beta`, an array of AnthropicBeta values
- `anthropic-workspace-id`, a string

Henrik gives his function two optional string arguments and one optional list. The documented example requests send `anthropic-version: 2026-10-21` and `anthropic-beta: managed-agents-2026-04-01`, so he uses those as the values his tool passes.